The "difficulty headroom" check in the eval-audit-and-sweep audit checklist, from Anthropic's "Picking the Right Model" workshop, looks at the spread of scores when results exist. If every strong model already scores ~95%+, the eval cannot discriminate at the top, and a sweep (running the eval across models and inference parameters) will differentiate mainly on cost. The checklist treats that outcome as still useful but worth saying in advance. If every model scores ~0%, the eval reveals nothing about relative capability and more often than not has a task or grader bug.